A lead-plus-helper team pairs a strong lead model with a cheap helper model on the same task. As a way to reduce the cost of a Claude-powered app it fails, because the lead pays roughly an order of magnitude in its own tokens to consume the help that the cheap model produces. That figure comes from measured behavior on representative benchmark evals, and a developer running an eval-driven cost-reduction search should re-measure it on the app's own eval.